Whether you set a beta header yourself when tagging claude.ai projects in Claude Enterprise depends on your client. With the latest Anthropic SDK or the latest `ant` CLI, the tool handles it. Update an older install before you start. If you build the HTTP requests on your own, add the header to each call, reads and writes alike. Project tags are still in beta, and the value to send is `ce-project-tags-2026-10-09`.